A lapsed gage calibration counts as a separate finding, which is why the calibration date gets checked, when available, as a measurement is copied as recorded along with its gage. The same step records who found the problem and when (timezone included), the condition measured or observed, the quantity found, the operation, the lot, the production work order, and the part with its revision. Anthropic's Claude for Manufacturing plugin sets this out as Step 1, "Capture the finding, structured," of its nonconformance report skill `ncr-writeup`.